The inventory-planner skill in Anthropic's Small Business plugin looks for stretches of zero sales that coincide with zero stock, as one of the data quality checks it runs before any math. Its ruling on such stretches is "These are stockouts, not demand." The skill's reference file `velocity_and_reorder.md` covers the matter further.